**A minimal role for a document uploader**

*I'm writing a small service on Claude Platform on AWS that uploads files, shows what's stored, removes stale ones, and checks which models exist at startup. I'd rather not use wildcards. Which actions exactly?*

For files, grant three AWS IAM actions with the `aws-external-anthropic` prefix: `CreateFile` for uploads (`POST /v1/files`), `ListFiles` for the listing (`GET /v1/files`) and `DeleteFile` for removal (`DELETE /v1/files/{id}`).

For models, the choice depends on the call. `ListModels` authorizes `GET /v1/models`, which fits your startup check, while `GetModel` authorizes looking up one model with `GET /v1/models/{id}`.

Nothing you described needs `GetFile`. Add it only if the service calls `GET /v1/files/{id}` or `GET /v1/files/{id}/content`, since that action covers both metadata and content download.